A `503` from the readiness probe of a self-hosted Claude Managed Agents server can mean that the inference provider is rejecting the server's credential. That answer is the default behavior, controlled by `health.upstream_affects_readiness` (`CMA_HEALTH__UPSTREAM_AFFECTS_READINESS`, default `true`). The credential check behind the probe runs every `60s` unless changed, and `5s` is the shortest period allowed. The period is configured with `health.check_interval`, or with the variable `CMA_HEALTH__CHECK_INTERVAL`.